**Q: New to this story. What does "65% faster" actually measure in the Carvana and Claude Tag results?**

It measures the time needed to reach an answer on one team. According to Anthropic's case study, Claude Tag reduced the time that Carvana's wholesale platform team required to reach an answer by 65%, for that team's issue and alert triage. Claude Tag is the Anthropic AI agent that Carvana, the online car retailer, runs in Slack. The saving came from Claude Tag reviewing tickets, build history, and code itself, material that an engineer previously would have searched more manually. The 65% belongs to the wholesale platform team and is separate from the 56% decline in alerts reported for Carvana's retail science channel.